**Q: Which hosts do I allow through the firewall so developers can use Claude Code managed from the Enterprise Admin Console (Claude Desktop 3P)?**

The terminal and the browser have separate lists.

The developer's terminal must reach `api.anthropic.com`, `platform.claude.com`, and your OpenTelemetry collector if you set one.

The developer's browser must reach:

- `claude.com`
- `claude.ai`
- `assets-proxy.anthropic.com`
- `platform.claude.com`
- `captcha.claudeusercontent.com`
- `hcaptcha.com`
- `*.hcaptcha.com`
- `challenges.cloudflare.com`

If your organization uses single sign-on, the browser needs three more hosts: `api.workos.com`, `auth.workos.com`, and `sso.claude.com`. Note that `platform.claude.com` is on both lists. Model requests also leave the terminal for your own provider or gateway, the one on the console's **Connection** page.